**If our primary owner creates a key with `read:compliance_user_data`, it only sees what she can already see in claude.ai, correct?**

Incorrect. A Compliance Access Key, the Claude Enterprise credential for the Compliance API, gets its reach from its scopes and the organizations it covers. With `read:compliance_user_data`, it can read every chat, file, project and session transcript in every organization that the key covers. That includes content the primary owner has not seen.

Handle such a key the way you would handle production database credentials. Keep it in a secrets manager, and never put it in source control or SIEM forwarder configuration. Since access is set when the key is created, decide its organization coverage before she makes it.